# Troubleshooting MCP Inspector TUI startup and OAuth callbacks

These entries cover the TUI, the terminal client of the MCP Inspector, and the loopback listener that receives its OAuth redirects.

**A second TUI fails with `EADDRINUSE` during authorization.**
Just one OAuth flow can occupy the callback port at a time, so a concurrent flow collides with the first. Give each instance its own fixed port with the `--callback-url` flag or the `MCP_OAUTH_CALLBACK_URL` environment variable. If the authorization server registers redirect URIs dynamically, port 0 asks the operating system for an ephemeral port:

```bash
mcp-inspector --tui --catalog mcp.json \
  --callback-url http://127.0.0.1:0/oauth/callback
```

**The redirect URI does not match the registration.**
Compare the registered value with the listener's address character by character. The default is `http://127.0.0.1:6276/oauth/callback`. A registration that uses `localhost` does not match it, since an authorization server sees `localhost` and `127.0.0.1` as separate URIs. The default port is fixed so that a static client, a Client ID Metadata Document (CIMD) or an enterprise-managed identity provider can be given a known URI, and a single registration then serves every session.

**Browser sign-in succeeds but the TUI never connects.**
Check where each program runs. When the TUI is on a remote host and the browser is on a different machine, the redirect reaches the listener only if the callback port is forwarded.

**The TUI is unusable in a CI pipeline.**
It depends on a real TTY that supports raw mode, so it will not run usefully in a headless CI job. Switch that job to the Inspector's CLI.